**Monitor activity that Bash hooks don't see in Claude Code**

Two cases involving the Monitor tool bypass hooks aimed at Bash. The first is a WebSocket watch, for which those hooks are skipped. The second is the `PostToolUse` event, where they are not triggered by Monitor calls. Both are exceptions to the rule, in Claude Code v2.1.314 and later, that Monitor shell commands fire `PreToolUse` and `PermissionRequest` hooks that have a `Bash` matcher.